**Q: I've heard Vapi found Claude's lead over other models got bigger on long tool chains. Is that right?**

That is what Vapi reported. Dev Seth, Manager, Product Engineering at Vapi, said, "The accuracy gap between Claude and the other models we tested widens with chain length and tool specialization." He was describing Composer, Vapi's agent for building voice agents through conversation. According to Seth, Composer often picks the right tool, chains a dozen of them in the right order, and tunes an assistant's settings across many interdependent configs. He said Claude got the full chain right far more often. The claim reflects Vapi's own comparison, which covered Claude Opus, Sonnet and Haiku, and the Claude case study quoting Seth gives no specific model versions.